**One price list for Claude Fable 5.2 and Claude Mythos 5.2**

Claude Fable 5.2 and Claude Mythos 5.2 carry identical token prices: $8 USD for each million input tokens and $40 USD for each million output tokens. Their predecessors, Claude Fable 5 and Claude Mythos 5, also matched each other, at $10 USD for input and $50 USD for output per million tokens. Both rates therefore fall by a fifth in either product line. Claude Mythos 5.2 is open only to organizations verified through Anthropic's verification programs.